**Telling a first running result from a progress update**

An application that sends progress updates for async tools on the Claude Messages API has to know whether a `tool_result` is the immediate first answer to a slow call or a later report of new output. Inspecting the block's `status` won't settle it, since both hold `"running"`. The distinction has to come from something else in your code. It belongs in the code that places results in `messages`, which the reference Python loop names `add_results`.